**`runs without the session's cost`**

`runs without the session's cost` in a `sessionStatusLine` entry of `main.log` means that Claude Desktop on third-party (3P) couldn't read its usage ledger, the local record of cost estimates. The status line program, which prints organization text above the message box, then ran with no `cost` in its input. The entry gives the cause. If `cost` comes back after a later turn ends or the app regains focus, nothing needs fixing.